Composability is the property that lets Claude skills build on each other. A skill cannot explicitly reference another skill, yet Claude can automatically use multiple skills together. Anthropic calls this one of the most powerful parts of the skills feature. Skills, which are directories of instructions centered on a skill.md file, are available on Free, Pro, Max, Ultra, Team and Enterprise plans with code execution enabled, and in beta for Claude Code users and API users of the code execution tool.